# Design note: a sales report as an MCP App in Claude

This note records choices for a sales report built as an MCP App, an interactive interface that Claude shows within the conversation.

**Two levels of detail.** MCP Apps should reveal complexity only when users need it. Our inline card shows a summary of the totals, and fullscreen mode offers the detailed breakdown by region.

**Heading sizes.** The host's heading tokens follow the pattern `font-heading-<size>-size`, running 12px (xs), 14px (sm), 16px (md), 20px (lg), 24px (xl), 28px (2xl), and 36px (3xl). Line height tightens as headings grow: `font-heading-<size>-line-height` is 1.4 for xs through md, 1.25 for lg and xl, 1.1 for 2xl, and 1 for 3xl. We chose md for the card title and xl for the fullscreen title.

**Weights.** The host offers `font-weight-normal` at 400, `font-weight-medium` at 500, `font-weight-semibold` at 600, and `font-weight-bold` at 700. The design needs only a regular and an emphasized weight, so we use normal and semibold.

```css
.card-title {
  font-size: var(--font-heading-md-size);
  line-height: var(--font-heading-md-line-height);
  font-weight: var(--font-weight-semibold);
}
.fullscreen-title {
  font-size: var(--font-heading-xl-size);
  line-height: var(--font-heading-xl-line-height);
  font-weight: var(--font-weight-semibold);
}
```

**What we left out.** Neither view contains a prompt field. Text entry and freeform input go to Claude's chat input, along with follow-up questions, requests for clarification, and requests to modify, refine, or redo something. Navigation to a different context or topic goes there too, as does anything that benefits from Claude's interpretation. A user who wants the report redone for another quarter, or who wants a dip in sales explained, types that request to Claude.